On Monday a recruiter worked through candidate emails with Claude on her office desktop. On Tuesday she opens Outlook on the web from her laptop at home, and the conversation is nowhere to be found. She also looks for a chat that she had with Claude in a spreadsheet and cannot see it in Outlook.

Nothing is broken. Claude for Outlook stores chat history locally in the browser using IndexedDB, a browser database, and does not sync it across devices or browsers. Monday's chat lives on the office desktop, in the place where she had it. History is also tied to a combination of three things: the add-in surface (which app the add-in runs in), her user ID, and her organization ID. Her Excel and Outlook histories are therefore separate, and the spreadsheet chat belongs to Claude for Excel.